An IT administrator at a regional bank, whose Enterprise custom role includes managing the organization's libraries, has just synced a GitHub repository holding six plugins to Claude. He wants to confirm that the source was added and then choose who gets each plugin, but he isn't sure where either lives.

On Team and Enterprise plans, the two show up in different places in **Organization settings**. The repository is a plugin marketplace, a source that plugins come from, and a marketplace the organization adds appears under **Marketplaces**, with its sync status and its number of items. The six plugins themselves appear on the **Inventory** tab of **Plugins & skills**, or on the **Plugins** page in the layout with a **Library** group. From each plugin's row menu there, he selects **Default access** to set its availability for claude.ai and Cowork.